Monthly API credits come included with the Claude Max and Ultra plans, but they cannot be spent in Claude Code or in the Claude apps. The restriction extends to usage credits, the option that lets a subscriber keep using Claude on the plan after reaching a usage limit. A Max or Ultra user who hits a limit in Claude Code therefore can't draw on the included monthly API credits to continue.